To debug timeouts, Gareth switched on full request-body logging at his company's LLM gateway. Scrolling through Claude Desktop traffic, he finds a colleague's home folder and Git branch, which nobody typed into a prompt.

They come from the `safeguards` request field, which describes the session so that the model provider can judge each action for Auto mode checks. Any gateway that logs request bodies records this field too. Its details include:

- Auto mode rules, with any added by the organization or, in Code sessions, by the user
- permission rules and folder paths, the user's home folder among them
- a user name, such as the device login or the part of the Git email address before the `@`
- Git state, such as the branch, the remotes, and the number of changed files

The provider's review needs the field passed through unchanged, so Gareth can't strip it from forwarded requests.